An hour before a tournament broadcast, an esports producer wants a pre-show check. She needs to confirm which account she is working under, which channels it has, and whether the channels for tonight's event are activated.

For live streams managed through Restream, the Restream plugin for Claude includes four channel and account tools:

```
list_channels
check_channel_api_access
check_event_channels_activation
get_current_user
```

Their names line up with her checklist. `get_current_user` concerns the current user, and `list_channels` lists channels. `check_event_channels_activation` is the check on activation of an event's channels. `check_channel_api_access` is a separate check on a channel's API access, an API being the interface through which one program talks to another.

All four appear in the tool list on the plugin's Claude marketplace page, next to its event, clip and chat tools.